Anthropic's article "Optimize code performance quickly" (October 6, 2025) lists five common causes of slow code. One is algorithmic bottlenecks, such as O(n²) complexity from nested loops. Another is the N+1 database query problem, in which database calls are made inside loops. The remaining three are inefficient database queries that don't use indexes properly, a lack of caching for repeated operations, and redundant data processing.